Legal work begun in one conversation does not have to be restarted from scratch, because earlier conversations can be resumed. `get_conversation_metadata`, `get_conversation_messages`, `list_conversation_history` and `continue_conversation` are all on the tool list of the integration that offers this, the Clio plugin in the Claude marketplace. Its listing describes the feature as "Pick up where you left off."